`beta.webhooks.unwrap` is the SDK binding for verifying Claude Managed Agents webhooks, written `client.beta.webhooks.unwrap()` in Python and available as a binding in other SDK languages. One call checks the delivery's HMAC signature, rejects a payload more than about 5 minutes old, and returns the parsed event. Use it in place of hand-rolled verification. This Flask example passes the raw body and the headers:

```python
event = client.beta.webhooks.unwrap(
    request.get_data(as_text=True),
    headers=dict(request.headers),
)
```